PR Steward in Claude Code has an option that each person sets for themselves, and a teammate's choice affects their GitHub pull requests. If the pull request is a teammate's and their own option is **Off**, that setting keeps PR Steward from starting. The step to take is to ask the teammate to comment `@claude steward` on the pull request.